Two questions guide many companies' decisions, according to Anthropic. The first is who will work with Claude: developers who build products, or employees doing everyday work. The second is which company should operate the service, AWS or Anthropic. A choice need not be exclusive, since options can be combined as a customer's needs change. These questions apply to picking among the ways to build with Claude on AWS, such as Claude on Amazon Bedrock and Claude Platform on AWS.